**Q: If Claude chains my tools in a script with programmatic tool calling, I assume every step's output still gets appended to the conversation, just later?**

That assumption is wrong. In programmatic tool calling on Claude Platform, Claude writes one script that calls several tools, and Anthropic's code execution sandbox runs it. The intermediate results from those calls never become part of the conversation history, which is how the feature relieves pressure on the context window.

It suits chains of tool calls that can execute as one script. The sign to watch for is your agent repeating the same run of small calls, the kind that could be handled as a single batch. When you see that pattern, programmatic tool calling is worth considering.